**Q: Claude Sonnet 5.6, Claude API. Can I just tell it to narrate between tool calls?**

Yes. Ask for progress updates in the system prompt. A progress update is a short note that Claude Sonnet 5.6 writes before a tool call, and a system prompt request is one of the documented ways to get it to write them. An illustrative instruction would be: "Between tool calls, write a note on what you found and what you are checking next."

On this model, notes longer than a sentence or two arrive as `thinking` blocks, while shorter remarks stay in `text` blocks. To see the text of the `thinking` updates with reasoning hidden, use `display: "updates"` with the beta header `thinking-display-updates-2026-08-18`. The model can still skip an update before any given call.